The Design plugin in `anthropics/knowledge-work-plugins` provides six slash commands. A command is an explicit workflow that the user invokes by typing it. `/critique` gives structured design feedback, `/design-system` audits, documents or extends a design system, and `/handoff` generates developer handoff specs. `/ux-copy` writes or reviews UX copy, `/accessibility` runs an accessibility audit, and `/research-synthesis` turns interviews, surveys and usability tests into actionable insights.